**Questions and answers: what the Claude API compliance activity feed leaves out of billing and repository records**

*Can `GET /v1/compliance/activities` show the organization's new tax ID or legal name?*
No. The `billing_detail_updated` activity reports that a billing detail changed and omits the value.

*What does that activity reveal, then?*
It names the detail and the action. The `field` property takes one of eight values: `tax_ids`, `legal_name`, `billing_address`, `currency`, `invoice_emails`, `payment_terms`, `purchase_order` or `unspecified`. The `action` property takes one of five: `set`, `removed`, `proposal_accepted`, `proposal_declined` or `unspecified`.

*Whose proposals do the two proposal actions refer to?*
They refer to changes that Anthropic proposed, which a member then accepted or declined.

*How are updated billing email recipients described?*
The `billing_emails_updated` activity gives totals and a flag. A record with `to_email_count` of 2, `cc_email_count` of 1 and `primary_email_set` true describes two "to" recipients, one "cc" recipient and a configured primary billing email.

*Could a credential embedded in a repository URL appear when a Claude Code agent is created?*
Not in `default_source_urls`, the field of the `ccr_agent_created` activity that lists the repositories the agent works on by default. Only scheme, host and path are kept there, with credentials and query parameters always excluded.

*Is that repository list always complete?*
It is limited to 100 entries, and a true `default_source_urls_truncated` indicates that further repositories were granted. Entries that could not be safely rendered are also missing, and `omitted_source_url_count` gives their number.